An internal auditor at a food distributor is asked to rate how well the company's controls are set up ahead of its AI pilots. Checks there are done by hand, usually after something has gone wrong. In the readiness matrix of Anthropic's Enterprise AI Transformation Guide, this falls under the risk and compliance dimension, scored from 1 to 6. A reactive approach with manual controls scores 1-2, the "Building foundation" level. An established program with regular audits scores 3-4, "Growing capability." A proactive approach with automated controls scores 5-6, "Transformation ready." The distributor's after-the-fact manual checks match the first level, so the auditor enters a 1 or a 2. An established program with regular audits is what the matrix describes for the next level.